Each Monday, Farid opens his saved multi-agent triage script, replaces the hard-coded issue numbers, and runs it in Claude Code. The weekly edit is tedious and easy to get wrong.

His script is a saved dynamic workflow, JavaScript that orchestrates subagents (paid plans, API access and supported cloud platforms; on Pro, turned on in `/config`). A saved workflow accepts input through the `args` parameter, which the script reads as a global named `args`. Farid supplies the numbers when he invokes the command:

```text
/triage-issues [1024, 1025, 1030]
```

This passes a JSON array, so the script can call array methods on `args`. The same mechanism carries a research question, a list of target paths or a configuration object. If he leaves the input off, `args` is `undefined` inside the script, a case worth handling before any array method is called.